Impatient with a slow agent, a web developer named Hugo presses `r` a couple of times to restart it. It then stalls several more times, and his Claude Code job reports `agent abandoned after 6 attempts`.

He is running a dynamic workflow, a script in which each `agent()` call starts a subagent. An agent gets at most five restarts, and restarts requested with `r` draw from the same allowance as the automatic ones that follow a stall. If the sixth attempt stalls too, the `agent()` call fails.

The wording `agent abandoned after 6 attempts` means the attempts did not all end the same way. The error lists the endings in order, so Hugo reads it to see what happened on each try, then asks Claude to relaunch the workflow.